Priya maintains a shared catalog of Claude Code plugins for her data team. After adding several entries, she ran `claude plugin validate` on the directory and got a terse error in the form `plugins.i.source: Invalid input`, with no hint about which character was wrong.

Her catalog is a Claude Code plugin marketplace, defined in `.claude-plugin/marketplace.json`. Each entry has a `source` that says where Claude Code fetches that plugin from. `Invalid input` on a `source` means the object matched no known source type. She should check three causes: an `npm` `package` containing `..`, a type that isn't one of the supported plugin sources, or a known type with a required field missing or of the wrong type, such as `github` without `repo`. On versions before v2.1.285, a relative path missing its leading `./` printed the same message. After fixing the entry, she reruns `claude plugin validate <path>`.